Which sessions were open when the grading agent of a coding-bootcamp platform was halted, and has the halt finished? The developer wants one small script that answers both without tripping over a changed field.

On a self-hosted Claude Managed Agents server, this Python SDK code prints the agent's status and then each session's ID, environment and status, archived sessions included:

```python
client = Anthropic()

agent = client.beta.agents.retrieve("agent_local_011CYm1BLqPXpQRk5khsSXrs")
print(agent.to_dict().get("status"))

for session in client.beta.sessions.list(agent_id=agent.id, include_archived=True):
    print(session.id, session.environment_id, session.status)
```

It reads session `status` safely, which matters because that field is an object during a pause for sessions that haven't ended. He reruns it until the agent's `status.type` is `paused`, usually within 30 seconds. The list is complete only for an administrator; anyone else doesn't see all of the agent's sessions.